Olu is reviewing a teammate's TypeScript branch that deals with agent definitions. The branch refers to a field on an agent that Olu has never seen, and he wants to know whether it is a typo, a home-made extension or something that really shipped. The project depends on the Anthropic TypeScript Vertex SDK.

The field, `execution_identity`, is real. It was added to Managed Agents agents as an API feature in version 0.21.0 of the Anthropic TypeScript Vertex SDK, released on 2026-10-14. The name is written in lowercase with an underscore. Olu checks the installed version and finds 0.20.0 from 2026-09-28, which predates the addition, so he asks for an upgrade to 0.21.0. He also warns his teammate that the same release introduced native OpenTelemetry tracing, which creates spans if the app registers a global tracer provider.